**Encrypted content errors in Claude Code**

```text
API Error: 400 ... Invalid `encrypted_content` in `search_result` block
API Error: 400 ... Invalid `encrypted_index` in `text` block
API Error: 400 ... Failed to decrypt web search result content
API Error: 400 ... Invalid `encrypted_stdout` in `encrypted_code_execution_result` block
```

The first three messages mean the conversation history holds content from the Claude API's hosted web search that the API can't decrypt. The fourth names something related: the output of a hosted code execution program that read such search results, which the API encrypts as well.